**A conversation about a cache read share of 62%**

Two engineers review a Claude API agent whose requests read 62% of their input from the prompt cache.

**Priya:** More than half the input is cached. I planned to move on to testing a cheaper model.

**Tomas:** I'd stay on caching. Across a full day of real traffic, the median agent loop read 84% of its input from the cache, and the top 10% read 94% or more. Under about 80%, you should look for something breaking the cache.

**Priya:** What should a healthy loop look like late in a task?

**Tomas:** Deep in a task, a well-built loop pays full price on under 1% of its input.

**Priya:** Why does caching come ahead of model choice?

**Tomas:** By default, each turn resends the system prompt, the tool definitions and every earlier turn. A 40-turn task sends its first turn 40 times, so cost climbs with roughly the square of the turn count. Anthropic advises turning prompt caching on before any other lever, and it was usually the largest one in their measurements.

**Priya:** How large?

**Tomas:** Without caching, token cost per task on SWE-bench Pro was 3.3 times the cached cost for Claude Opus 5.5 and 3.1 times for Claude Sonnet 5.5. A small bug-triage agent on Claude Sonnet 5.5 reached 7.3 times. Claude Haiku 5.5 on short Claude Managed Agents sessions showed 1.7 times, since shorter loops re-read less.

**Priya:** Can I quote those for our agent?

**Tomas:** No. They're internal and directional results, so measure your own workload.